A Connector, in the Claude Connectors API, is a remote MCP server that an organization has added for its members. It can arrive in four ways: from the connector directory in claude.ai, as a custom connector added by URL, through approval of a Connector Request, or as an addition made by Anthropic. The `created_by` field on the connector object shows who added it. The Connectors API is a beta feature that only Claude Enterprise organizations can use.